To practice explaining how a setting influences a plot, a student needs a passage suited to that skill, such as a story whose setting is vivid and rich. Choosing such a story is something Claude might do when it examines texts and pairs them with particular comprehension skills. Anthropic's case study calls this use content analysis and gives it as one way Amira Learning applies Claude in the Amira reading tutor.